# Troubleshooting: 400 errors after switching to `claude-fable-5-2`

Several Messages API requests that worked on an earlier model are rejected by Claude Fable 5.2. Match the pattern of failures to a cause.

**Every request fails on the Claude API.** If the organization or workspace ran `claude-opus-5-5` under a legacy zero data retention (Legacy ZDR) arrangement, the likely cause is retention. Claude Fable 5.2 requires 30-day data retention unless Anthropic expressly authorizes otherwise, and requests return `invalid_request_error`. Turn on 30-day retention for the workspace or ask your Anthropic account team about eligibility.

**Requests that force a tool fail.** `tool_choice` values `{type: "any"}` and `{type: "tool", name: "..."}` were valid on Claude Fable 5. Claude Fable 5.2 returns `invalid_request_error` for both, and token counting does the same. Use `auto`, or `{"type": "none"}` when no tool may be called.

**Requests with the advisor tool (beta) fail.** When Claude Fable 5.2 is the executor, the model running the request, its advisor must be `claude-fable-5-2` or `claude-mythos-5-2`. Advisors that a Claude Opus 5.5 executor allowed, such as Claude Fable 5.1 or Claude Opus 5.5, are rejected.

**Computer use requests fail outside Amazon Bedrock.** Replace the `computer_20251124` tool entry, which Claude Fable 5 accepted with its beta header, with `computer_toolset_20260801`.

**Failures start partway through a conversation.** Claude Fable 5.2 runs a prefix check: a `thinking` block you send back must still be preceded by the same `system` prompt, `tools`, and messages. Editing any of them causes the 400. Resending the identical body fails again, so find the edit and fix it.